**We build our end-of-job summary by concatenating `agent.message` events, on the theory that all agent text comes through them. Safe with async tools in Claude Managed Agents?**

No, that theory doesn't carry over. `agent.message` is the stream event that carries a message from the agent, such as a drafted release note or the outcome of a deploy. In a session with async tools (beta), where the agent makes calls from short scripts and keeps working while they run, you shouldn't depend on getting this event for all of the agent's text.

You can still display these events when they arrive. What needs to change is any logic that treats them as the complete record, or that blocks until one appears for a particular piece of text.